Interrupting an agent, answering a tool call and adding system context look like different operations, yet Claude Managed Agents routes them through one URL. The event type determines the action: `system.message`, `user.define_outcome`, `user.custom_tool_result`, `user.tool_confirmation`, `user.interrupt` or `user.message`. An integration needs no separate endpoint per action, since all six are sent to a session with `POST /v1/sessions/{id}/events`.